**How should I confine Claude's memory tool paths to the memory directory in Python?**

*My handler already checks that each path starts with `/memories`. What else belongs in there?*

Keep the prefix check, and add canonical resolution: resolve the path to its final form, then confirm that it still sits inside the memory directory. A path such as `/memories/../../secrets.env` passes the prefix test and fails the second one. Your application runs the memory tool's file operations, so these checks live in your handler. Use your language's built-in path utilities, which in Python include `pathlib.Path.resolve()` and `relative_to()`:

```python
from pathlib import Path

ROOT = Path("/srv/agent-memory").resolve()

def safe_path(path: str) -> Path:
    if path != "/memories" and not path.startswith("/memories/"):
        raise ValueError("Path must start with /memories")
    target = (ROOT / path[len("/memories"):].lstrip("/")).resolve()
    target.relative_to(ROOT)  # raises if outside ROOT
    return target
```